`GET /v1/organizations/spend_limits`, the beta List Spend Limits endpoint of the Claude API, groups a Claude Enterprise organization's limits by scope type, meaning the kind of thing each limit applies to. The groups arrive in this sequence: `organization`, `seat_tier`, `rbac_group`, `organization_service`, `user`. Inside one type, the limits follow a fixed order, and that order is not the order of creation. The `anthropic-beta` header must contain `spend-limit-reads-2026-09-26`.